**Worked example: preparing a third-party deployment for Claude Desktop v18.19841.1**

Priya administers a third-party (3P) deployment of Claude Desktop. It uses Amazon Bedrock with a credential helper, has no `inferenceModels` setting, and connects to Linux SSH hosts. She prepared for the release of 2026-12-01 in four parts.

**Models.** The release made new Bedrock sessions with no saved model start on a geographic profile such as `eu.`, where AWS lists one, for setups with an API key or credential helper and no `inferenceModels`. AWS charges more for it, under a separate quota, so Priya listed `global.` IDs in `inferenceModels`. The `sonnet` alias needed no work, because it still meant Sonnet 4.5 with Bedrock. A colleague on Vertex AI or Foundry would have seen it move to Sonnet 5.5, unless an `inferenceModels` entry had `anthropicFamilyTier` set to `sonnet`. Such an entry should name a current Sonnet that the account serves.

**Network.** Crash and error reports moved from Sentry to claude.ai, a breaking change that meant blocking Sentry no longer stopped them. Priya wanted the reports, so she allowed `claude.ai` and planned to remove the Sentry hosts once every device had updated. Setting `disableEssentialTelemetry` to `true` would have stopped them.

**SSH hosts.** She adopted `sshHostProgramsPreinstalled` (beta) through device management. The app then ran the programs that it would install only from a root-owned folder that she filled. She scheduled that work ahead of device updates for each release, since devices can't connect otherwise.

**Plugins.** The update refetched git entries in `allowedPluginMarketplaces`, even at a pinned commit, and copied files behind symbolic links. One plugin folder was a submodule and would have been left out, as would a link the app can't copy. She replaced it with real files and updated the pin.